**Q: My day job has an IP clause that covers what I write. Am I right that I could still sign the Anthropic Rust SDK's individual CLA if my employer waives its rights?**

Yes, a waiver is one of three accepted routes. In section 4 (Legal Entitlement) of the Individual Contributor License Agreement (CLA) v2.2 for the Anthropic SDK for Rust, you represent that you are legally entitled to grant the license. If your employer has rights to intellectual property you create that includes your Contributions, you also represent one of the following: that you have received permission to make Contributions on behalf of that employer, that your employer has waived such rights for your Contributions to Anthropic, PBC, or that your employer has executed a separate Corporate CLA with Anthropic, PBC.